A product manager, Caleb, notices that a memory now reads differently from last week. He asks an engineer when it was changed and who changed it.

The first question is answered by the `anthropic_beta_memories` data source of the Anthropic Terraform provider (public beta). Each item in its `items` list carries two timestamps in RFC 3339 format: `created_at`, when the memory was created, and `updated_at`, when it was last changed.

The second question takes one more step, because the answer is on a memory version. Each item has a `memory_version_id` (`memver_...`), the ID of the version that holds the memory's current content. To find out who made the change, the engineer looks at `created_by` on the memory version that `memory_version_id` references. Caleb gets the time from `updated_at` and the author from that version's `created_by`.